`BetaManagedAgentsWebFetchURLSourceUserInputParams` is a parameter type in the Claude Managed Agents beta API that controls whether URLs in the text of user messages may be fetched. A request can give it as a plain string or as an object, for four accepted values in total:

```json
"all"
"none"
{"type": "all"}
{"type": "none"}
```

Responses use the object form, so a value sent as a string comes back as {"type": "all"} or {"type": "none"}.